**Q: Worth including the compaction call itself in the requests I capture for `prefix_diff.py`?**

Yes, it enables more checks. `prefix_diff.py` compares captured Claude API requests in the preserved-thinking migration workflow. When the on-demand compaction request (beta `compact-2026-09-04`) is in the capture, the script does three things:

- It checks that request's `system` and `tools` against the conversation's.
- It compares the `system` and `tools` of the adopting request, the first one carrying the `compaction` block, against the compaction request.
- It checks that the range of messages you dropped is the messages the compaction request carried.

These matter because changed `system` or `tools` can invalidate the kept turns' thinking, and adoption requires dropping exactly the summarized messages.